**Design note: where Claude for Excel data goes**

Claude for Excel, the Excel add-in for Pro, Max, Team, and Enterprise plans, handles conversation data in several places, each with its own rules.

**What leaves the workbook.** For a user who signs in with a Claude account and connects directly to Anthropic, the add-in sends conversations to Anthropic. That includes the workbook content Claude reads and any files the user attaches.

**The backend.** Inputs and outputs are deleted on the backend within 30 days of being received or generated, apart from the cases described in the privacy article "How long do you store my organization's data?". After deletion, data stays cached for a number of hours so that users can still reach context in workbooks they closed recently. Custom data retention settings that an organization has configured are not inherited by Claude for Excel.

**The browser.** Chat history is a local copy held in IndexedDB, the browser storage the add-in uses. Devices do not sync it with one another. It survives a reinstall of the add-in and a switch between Claude add-ins, and the user can clear it from Settings whenever they like. Clearing it affects that local copy alone: the messages and attachments Anthropic keeps remain.

**Enterprise visibility.** Enterprise audit logs and the Compliance API are two separate features, and they treat the add-in differently. Audit logs contain no Claude for Excel activity. The Compliance API does include Claude for Excel sessions for Enterprise organizations that have it enabled. No extra setup is needed for that coverage, and the same Compliance Access Keys apply.